Headline contamination in a Claude API eval happens when failures that are not the model's are silently scored, as 0 or as pass, and blended with real answers. To check for it, trace how the runner handles six situations: a timeout, an API or rate-limit error that persists after retries, output that cannot be parsed, a response cut off at `max_tokens`, a tool that threw, and a grader that failed.